Managed settings are Claude Code settings that an organization deploys to its developers, and they can shut off connections that fall outside the HIPAA configuration. That configuration, a Claude Enterprise organization setting, takes effect only with a Claude Enterprise sign-in and a direct connection to the Claude API. When a computer connects some other way, an administrator can use managed settings to block cloud providers, gateways, and credentials set with `ANTHROPIC_API_KEY`, `ANTHROPIC_AUTH_TOKEN`, or `apiKeyHelper`.